**Q: I thought Claude could only ask for one tool per reply. Do I have to wait a full turn for every tool call?**

No. Claude can natively run multiple tools at the same time. When Claude wants a tool, its assistant message includes a tool use part, which is a request for your code to run that tool. One assistant message can hold more than one of these parts, each asking for a separate call, such as two date calculations with an `add_duration` tool.

The Claude Academy course "Claude with Amazon Bedrock" adds a caveat: some versions of Claude don't take advantage of this ability as much as you might wish. A batch tool, which is a tool you define that invokes several other tools, greatly increases the chances of getting multiple calls in one message.